The Zoom REST API, as the `build-zoom-rest-api-app` skill in the partner-built Zoom plugin (anthropics/knowledge-work-plugins) describes it, covers meeting management and user provisioning, the latter meaning an automated lifecycle of create, update, deactivate and delete. Its feature list also names webinar operations, cloud recordings, reports and analytics, Team Chat, Zoom Phone and Zoom Rooms. AI Companion is listed too, providing meeting summaries, transcripts and AI-generated content.